On both the Claude API and Claude Platform on AWS, Claude Managed Agents is in beta. Teams that plan to serve a `self_hosted` environment with the prebuilt workers, such as the `ant` CLI's `ant beta:worker poll`, are therefore building on a beta feature on either platform. The beta header that goes with it is `managed-agents-2026-04-01`.